# Worked example: pausing trace delivery through Google Cloud (Anthropic managed)

A team reaches Claude through Google Cloud (Anthropic managed) and wants to stop deliveries while it rebuilds its trace collector. The collector is registered as a telemetry destination, meaning an OTLP/HTTP endpoint that receives the organization's OpenTelemetry spans. The Update a Telemetry Destination endpoint can disable it.

**The address.** The host is `claude.googleapis.com`. After `/v1/projects/` comes the Google Cloud project, then `locations/global`, then `claudeOrganization/invoke`. Everything after that segment is the ordinary Claude API path, ending in the destination's `tdst_...` ID.

**The credential.** The request uses a bearer token from Google's Application Default Credentials. The shell substitution `$(gcloud auth application-default print-access-token)` prints the token into the `Authorization` header when the command runs.

**The other headers.** `Content-Type: application/json` and `anthropic-version: 2026-10-21` are identical to those in a curl request to the direct Claude API or to Claude Platform on AWS.

**The body.** The basic pattern ends in `-d '{}'`, but a real update sends at least one field. Here that field is `state`:

```bash
curl https://claude.googleapis.com/v1/projects/$ANTHROPIC_GOOGLE_CLOUD_PROJECT/locations/global/claudeOrganization/invoke/v1/organizations/telemetry_destinations/$DESTINATION_ID \
    -H 'Content-Type: application/json' \
    -H 'anthropic-version: 2026-10-21' \
    -H "Authorization: Bearer $(gcloud auth application-default print-access-token)" \
    -d '{"state": {"type": "disabled"}}'
```

Spans produced while the destination is disabled aren't delivered later, so the team accepts a gap in its traces. When the collector is ready, the same command with `{"state": {"type": "enabled"}}` restarts deliveries. Enabling the destination doesn't reset its `delivery_health`.